`user.message` events relay more than text when the `auto` permission policy is active in Claude Managed Agents (beta): the server reads their content as your intent while evaluating tool calls. That includes untrusted end-user input that your application passes along in them, so such input can lead the server to allow a call. Configure `always_ask`, which holds each call for your approval, on every tool that you would not let that end user run without review.